Claude for Excel activity is not included in Enterprise audit logs. The Compliance API is a separate feature from those audit logs, and it does cover the add-in: for Enterprise organizations with the Compliance API enabled, Claude for Excel sessions are included in it. No additional setup is required for this coverage, and the same Compliance Access Keys apply.